A travel company has three Azure services that call Claude: an itinerary builder, a review summarizer and a support triage worker. To reduce setup, the platform engineer drafts one shared access rule, then realizes that cutting off the summarizer would disturb the other two.

With Workload Identity Federation, each service exchanges a Microsoft Entra token for a short-lived Anthropic access token, and a federation rule decides which tokens qualify. The recommended layout is a separate federation rule for each Azure managed identity, not one rule that authorizes several.

Here that means three rules, each with `claims.oid` set to one identity's full object ID. If the summarizer's Entra token leaks, the engineer disables that service's rule. Its access is revoked without affecting the itinerary builder or the triage worker.